A business journalist knows only a chipmaker's stock symbol and needs its newest annual report, along with the date it was filed and a reference number for her notes.

The `edgartools` Python package handles this, as the `edgartools-sec-data` skill in anthropics/cwc-workshops shows. After setting the SEC contact identity with `set_identity`, `Company` looks up a company by ticker or by CIK and exposes `name`, `cik` and `industry`. `get_filings` lists filings of one form, such as "10-K", "10-Q", "8-K" or "DEF 14A", and `.latest()` returns the most recent of that form.

```python
from edgar import Company

company = Company("NVDA")
company.name, company.cik, company.industry

filings = company.get_filings(form="10-K")
latest_10k = filings.latest()
latest_10k.form, latest_10k.filing_date, latest_10k.accession_no
```

The last line gives her the form type, the filing date and the accession number.